Major transactions still call for outside counsel, even when a board consent has already been drafted with Claude's help. A draft is no substitute for that review, and the scope warning about major one-off actions is described as genuine rather than boilerplate. This is one of the limits declared by `/written-consent`, the skill in Anthropic's claude-for-legal corporate-legal plugin that is meant for routine consents such as officer appointments and equity grants.